**Q: When I turn off one of our Claude API telemetry destinations for maintenance, I'd like to record why. How do I fill in the reason field?**

You can't fill it in. In the Claude API's beta Telemetry Destinations endpoints, the state that a caller sets on a registered OpenTelemetry destination is described by `BetaTelemetryDestinationStateParams`, and it is set by `type` alone. The choice is between the enabled variant, `BetaTelemetryDestinationStateEnabledParams`, and the disabled one, `BetaTelemetryDestinationStateDisabledParams`.

Only the API sets the `reason` of a disabled state. When a caller disables an enabled destination, the reason that the API records is `caller`.